**A checklist item that depends on earlier responses**

Before resending a paused request, look back over the responses that the turn has produced so far. Did any of them include a `container`? If one did, the resuming request needs a second identifier besides the resumption token: the container ID, sent in the same request that sets `resumption.token`. This conditional step is part of sending the token back in Resumable Messages, the beta feature that lets one Claude API assistant turn span several requests.